**Paste code instead**

**Paste code instead** is the fallback sign-in option in the closed Claude Science desktop app, for use in a browser tab or in the Windows app when approval in the browser doesn't move the app forward. The steps are:

1. On the sign-in screen, select **Paste code instead**, then **Open on web**.
2. Approve access and copy the whole code that the page shows.
3. Paste it into Claude Science, and select **Continue** if sign-in doesn't proceed by itself.

A typical case is a remote server, where the sign-in can't return through the SSH tunnel.